**I'm about to roll out the RingCentral Chat plugin for Claude to my group. It's a finished, stable release, right?**

No, the RingCentral Chat integration for Claude is currently in Beta. According to its marketplace listing, the features are being actively refined and user feedback is being gathered. The listing also carries an explicit note: "As a Beta connector, functionality and server features may evolve based on community and user feedback." What the plugin does in RingCentral Team Chat today could therefore differ later, so plan your rollout with that possibility in mind.